A monthly reporting job may pull activity summaries along with per-user usage and cost figures from the Claude Enterprise Analytics API. Upgrading that job to Claude API version `2026-10-21` calls for two edits. The activity summaries response lost `summaries`, and the two per-user reports lost `actor.email`. The job should read `data` for the first and `actor.email_address` for the second.